Suppose a table of de novo protein binders or miniproteins carries nothing but structure-predictor confidence scores such as ipSAE, ipTM and pAE, and someone must now rank, filter or finalise them. That situation, for any protein target, is the one addressed by binder-gauntlet, a skill in the anthropics/life-sciences repository that Anthropic publishes on GitHub. It validates the designs and profiles their developability. Its intended use is not confined to the final decision, since it is also meant to steer a design campaign at each selection round.